# Handoff memo: connecting to our team's self-hosted Claude Managed Agents server

**To:** developers joining the project
**From:** the platform team that runs the server

The server is already up, so you don't need to start the quickstart stack or deploy anything on Kubernetes. That covers the first of the three prerequisites for calling its API. The other two need something from you.

**Access to the server.** Because we operate it, we are the ones who tell you its address and how to authenticate. Ask us for both. On servers that use single sign-on, developers follow a separate procedure for logging in from a terminal.

**The `ant` CLI.** Install the latest version.

Access to the self-hosted product itself is a different matter. It is requested from the Anthropic account team. If you are a member of a Claude Console organization that has already been given access, sign in to the Claude Console and switch to that organization.

**Your terminal.** Open one that you use only for this server, and set `ANTHROPIC_BASE_URL` to the address and `ANTHROPIC_API_KEY` to the server API key. Both the SDK and `ant` pick these up, which is why this Python client needs no arguments:

```python
from anthropic import Anthropic

client = Anthropic()
```

Claude Code and `docker compose` read the same two variables, so run them somewhere else.

**Your first agent.** Create it just as you would on Anthropic's hosted Managed Agents service, with the client aimed at our server. If you prefer raw HTTP, edit each URL so that `$ANTHROPIC_BASE_URL` stands where `https://api.anthropic.com` was. Be aware that a self-hosted server can refuse the model you choose.